`review_date` is the end date of an attestation in claude.ai Security posture, where an attestation is a person's recorded statement about a recommended control. Security posture sets the end date when someone saves the attestation, placing it 90 days after the save. The person saving has one alternative, which is to save without an end date. An attestation saved that way gets none.